**Our router picks `tool_choice` per turn and stamps new `metadata` on every request. Does Claude Opus 5.6 treat that as tampering with the conversation's thinking?**

It doesn't. When you send thinking blocks back to a model with preserved thinking, such as Claude Opus 5.6, the Claude API runs a prefix check. That check compares the content before each block with what was there when Claude produced it, and it looks at only three things: `system`, `tools`, and messages.

Request parameters fall outside the comparison. You can vary `tool_choice`, `metadata`, `model`, `effort`, `max_tokens`, `thinking.display`, and other parameters without the prefix check counting a change. Editing the `tools` definitions is different, because even one altered word in a tool description counts.